In Anthropic's 2026 Agentic Coding Trends Report, the first of four priorities listed for organizations planning for 2026 is mastering multi-agent coordination, meaning several AI agents working together rather than one working alone. The report's stated reason is to handle complexity that single-agent systems cannot address. It counts this among the areas that demand immediate attention during 2026 planning.